The user profile argument in the SDK client for Claude Models on Google Cloud (Google managed) takes the ID of an end customer's user profile, and the client sends it as a header. Use the latest version of the client for this. On this platform the ID belongs in `anthropic-user-profile-id` and stays out of the request body:

```
anthropic-user-profile-id: uprof_011CZkZCu8hGbp5mYRQgUmz9
```